**Q: I assumed `isLocalDevMcpEnabled: false` in Claude Desktop on 3P shuts off every plugin MCP server in Code sessions. A user's plugin is still connecting, though. Why?**

The key targets local (stdio) MCP servers only. With `isLocalDevMcpEnabled` set to `false` and `allowedPluginMcpServers` unset, a Code session refuses:

- local servers bundled in plugins from marketplaces, or in plugins users install themselves
- local servers that users define on Claude Code's side (`~/.claude.json`, a project's `.mcp.json`, or `claude mcp add`)

Those plugins' remote servers still connect, which may be what your user sees. The servers of plugins that your organization requires or installs automatically are also excepted from the refusal. The rule is applied as managed policy, which a separately deployed Claude Code policy can replace.